Claude Console sign-in in Claude Desktop on 3P, used when Anthropic's Claude API is the inference provider, is kept encrypted on the user's device. The app renews it as needed and creates no API key to do so. About a month after a user signs in, the app asks that user to sign in again. Versions before 3.1623.0 behaved differently and created a personal API key in the Console organization at sign-in.